**Go developer here. My Claude Managed Agents client switches on `StopReason` to spot refusals. What else should it read after we move to async tools?**

Add two more inputs. In Claude Managed Agents (beta), a session with async tools lets the agent keep working through scripts while tool calls run, and a client reads refusals and failed turns from three places:

1. `StopReason`, which you already have (`stop_reason` as the base name, `stopReason` in Java and PHP).
2. `StopDetails` on idle events (`stop_details` as the base name, `stopDetails` in Java and PHP).
3. `session.error` events.

C# uses the same capitalized names as Go. Keep in mind that after a refusal or an error, the agent can stop while its scripts stay open, and those scripts can keep the session `running`.